So that a person reviews every fix for a production error, one Claude Managed Agents example has the host open the pull request through a custom tool. Before that step, a webhook has started a session for the Sentry issue, and the agent has read Seer's root cause analysis and the stack trace, reproduced the bug in a mounted GitHub repository with a failing test, and pushed a branch. The example uses the Sentry MCP server and is named Managed Agents: Sentry Autofix in Anthropic's claude-quickstarts repository.